**Getting the units right in a self-hosted Claude Managed Agents settings file**

Numbers in the YAML settings file of a self-hosted Claude Managed Agents server come in bytes, tokens and dollars. The unit depends on the key.

**Bytes.** `limits.max_event_read_bytes` caps how much of one thread's events the server reads into memory. `limits.max_model_request_bytes` caps the messages in one model call and defaults to `67108864`, which is 64 MiB. When messages exceed that cap, the server drops images and PDFs, then summarizes, and ends the session if they still don't fit. Only a model gateway that accepts larger calls justifies a higher value. Both limits can end a very long or large session permanently, and a custom value for either should be no smaller than 1 MiB.

**Tokens.** `compaction.triggers` maps each model ID to the context size at which a turn compacts its history. The floor is `50000`, the default is about 90% of the model's context window, and every listed model must support compaction. It has no environment variable. In a model's `models.settings` entry, `thinking_budget` counts tokens and is sent when `thinking` is `enabled` (the other mode is `adaptive`). The entry's `max_tokens` applies to each model call and cannot exceed the model's output limit.

**Dollars.** Prices feed the session cost used for session budgets, and each one goes in quotes. The file-only `pricing.models` map gives `input` and `output` in US dollars per million tokens. Omitted models stay at Anthropic's list prices as of the server's release. `pricing.session_runtime_per_hour` is US dollars per hour that a session runs, and it defaults to `"0"`.

**Cents.** A Managed Agents budget amount uses a different unit from those prices: it is in cents, so `"500"` means $5.